**MCP App inline cards on mobile**

Inline cards, the compact MCP App components embedded in a Claude conversation, render full-width within the conversation on mobile. Every tap target on the card should be at least 44pt. Content should adapt to narrower viewports without horizontal scrolling. MCP Apps are interactive interfaces that appear within Claude's conversational flow.